Behind a concert venue's planning assistant sits hand-written glue code that executes seating, staffing and vendor lookups, then posts each answer back to Claude. A second piece tries to time a summary of the long chat so that it doesn't land in the middle of a lookup.

The tool runner, a helper in the SDKs, takes over the first job. It runs the tool-use loop: when Claude calls one of your tools, the runner executes it and sends the result back.

The tool runner compaction helper, a Messages API feature, takes over the second. On-demand compaction replaces earlier messages with a summary Claude writes when your application asks. The helper is a method on the tool runner that sends that compaction request for you once the current turn and its tool calls finish.